**Working curl for creating a Claude API user profile?**

*Just need something I can paste into a terminal.*

This request to the Claude API's Create User Profile endpoint registers one end customer, here a US business named "Example User". It expects your API key in the `ANTHROPIC_API_KEY` environment variable.

```bash
curl https://api.anthropic.com/v1/user_profiles \
    -H 'Content-Type: application/json' \
    -H 'anthropic-version: 2026-10-21' \
    -H "Authorization: Bearer $ANTHROPIC_API_KEY" \
    -d '{
          "external_user_details": {
            "account_status": "active",
            "country": "US",
            "entity_type": "business",
            "onboarded_at": "2024-11-02T08:15:00Z",
            "reference_id": "user_12345"
          },
          "metadata": {},
          "name": "Example User"
        }'
```

Replace the values with your customer's details. `reference_id` is your own reference for the customer, and `country` has to be two uppercase letters. A 200 response includes the new profile's `id`.